**Two of our child orgs return checkpoints with different origin strings when I use the same parent key. Is something misconfigured?**

Nothing is wrong. The Access Transparency transparency log (beta) is kept per organization, and a parent-organization key gives read access to enrolled children's logs without merging them. Each child organization has its own log, its own origin, and its own saved checkpoint. A checkpoint is the signed statement that commits to every entry so far through a Merkle tree hash. The origin is the log's fixed identifying string:

```
axt.anthropic.com/<your organization UUID>
```

Two children have two UUIDs, so their origins differ, and each origin stays the same for the life of that organization. Store each saved checkpoint under the child it came from, and use it only with that child's log.